One extra dollar per attempt is what a veterinary-clinic scheduling vendor is reluctant to spend on its Claude Opus 5.5 coding agent, so turns stay short. Anthropic's internal repository-task benchmark shows what that dollar bought. The setting is the output cap, the token limit on a single turn. On September 19, 2026, Opus 5.5 at its default effort, `medium`, solved 57.6% of tasks at a 16,384-token cap for $3 USD per attempt at list prices. At 64,000 tokens it solved 75.6% for $4 USD. At 128,000 it solved 68.9%, but that drop is not an effect of the cap: both larger-cap figures are single runs, and no attempt was cut off in either. The vendor should trial 64,000 on its own repository tasks and count solved tickets alongside spend.